**The `import` block for a Claude Tag channel**

A Terraform `import` block brings a Slack channel that is already set up in Claude Tag under management and keeps its stored settings. Add it instead of writing a resource block. Its `id` is the channel's `slch_` ID, which isn't Slack's own ID. This works with Anthropic's Terraform provider and the beta Claude Tag API, for Claude Enterprise organizations only.

```hcl
import {
  to = anthropic_beta_claude_tag_slack_channel.incidents
  id = "slch_011CZkZmRt4vNq8sHbYw2KdX"
}
```